**How do skills and tools show up when I retrieve a Managed Agents session on Amazon Bedrock?**

They appear as two arrays inside the session's `agent` object. The example response of the beta Get Session (Amazon Bedrock) endpoint has one entry in each:

```json
"skills": [
  {"path": "/opt/company-skills", "type": "sandbox_path"}
],
"tools": [
  {
    "configs": [],
    "default_config": {
      "enabled": true,
      "permission_policy": {"type": "always_ask"}
    },
    "type": "agent_toolset_20260401"
  }
]
```

The skill entry is of type `sandbox_path` and points to `/opt/company-skills`. The tool entry is of type `agent_toolset_20260401`. It has a `configs` array, empty in this example, and a `default_config` in which `enabled` is `true` and the `permission_policy` type is `always_ask`.